**My hook's edits to Claude's plan are being ignored**

*I return a rewritten `plan` in `updatedInput` from a PreToolUse hook on `ExitPlanMode`, but the original plan still shows up. Bug?*

That is expected behavior in Claude Code. `ExitPlanMode`, the tool that presents a plan for approval before Claude leaves plan mode, works from a plan file. When your hook's `tool_input` includes `planFilePath`, Claude Code reads that file again once your hooks have run, and it disregards the plan content and path that you put in `updatedInput`. To change the plan, have the `PreToolUse` hook take `planFilePath` from its input and write the revised Markdown to that file. The re-read then picks up your version.